For a backend that creates or updates Zoom resources on internal request, the authentication model is S2S (server-to-server) OAuth. Two Rivet modules form the base of such a service, `UsersS2SAuthClient` and `MeetingsS2SAuthClient`, and a third, `AccountsS2SAuthClient`, may be added but is optional. The Zoom plugin for Claude, found in the anthropics/knowledge-work-plugins repository, gives this setup in its rivet-sdk skill under the name "ISV Admin Automation Service".